**No error appeared, yet the references are absent**

A product comparison tool has Claude look up information online and return it as schema-shaped JSON. The call completes normally, and the developer looks through the JSON for citations and finds none. That is the expected result on the Claude API: combining web search with JSON outputs (`output_config.format`) goes through without the 400 error that enabling citations would trigger, and the JSON carries no citations.